The ib-check-deck skill's IB Terminology Reference, found in the pitch-agent plugin of Anthropic's anthropics/financial-services repository, covers valuation language in two entries of its replacement table. It changes "cheap valuation" to "attractive valuation" or "valuation discount". It changes "expensive" to "premium valuation". The table labels the original words casual or informal and labels the replacements the investment banking (IB) standard.